SonarQube Agent Plugins, the Claude Code plugin for SonarQube code quality and security analysis, relies on the SonarQube CLI (command-line interface) for two parts of its setup. According to the plugin's Claude marketplace listing, the CLI installs the MCP (Model Context Protocol) server registration and the secrets-scanning hooks as part of setup. The plugin includes a guided skill for setting up that CLI.